Free support, paid support, or no support: a person who submits original work to Anthropic, PBC under the contributor agreement for the Claude for Financial Advisors project may choose any of the three. The agreement sets no expectation that they support that work, which it calls a Contribution, beyond what they themselves desire to offer. This rule is found in Section 6 (Support and Warranties) of the project's Individual Contributor License Agreement v2.2, kept as CLA.md in the GitHub repository anthropics/claude-for-financial-advisors.